**How to get started with Anthropic's IP Allowlist API**

The IP Allowlist API is the part of Anthropic's Admin API that works with an organization's IP allowlist, its list of permitted IP addresses. Through it, an organization can fetch the list and replace it. These steps cover the first call.

1. **Check the organization type.** The IP Allowlist API is offered to eligible Claude Enterprise organizations and eligible Claude Console organizations. Anthropic announced on Dec 9, 2026 that these organizations could manage their IP allowlist with the Admin API, in beta.

2. **Add the beta header.** The read request carries the `admin-ip-allowlist-2026-10-22` beta header. The date inside that identifier, 2026-10-22, differs from the announcement date of Dec 9, 2026, so copy the identifier exactly as written.

3. **Read the current list.** Anthropic's suggested first move is to retrieve the allowlist that the organization has now, following the IP Allowlist API docs:

   ```
   GET /v1/organizations/ip_allowlist
   ```

4. **Replace the list when it needs to change.** Replacing is the second capability that the IP Allowlist API offers alongside reading, and it also goes through the Admin API.

5. **Allow for beta changes.** Anthropic states that the IP Allowlist API is in beta and that it may change during the beta. That warning applies to Claude Enterprise and Claude Console organizations alike.